**`attestation: null` and the Match verdict**

A `null` `attestation` in a Compliance API Security posture response is a Match, needing no action in the daily check, when the newest stored activity is `lapsed`. It also matches a `cleared` activity or no activity at all, except when `status` is `failed` and `current_value` is `null`. One Match has an attestation present: a `lapsed` activity with Accepted risk (`accepted_risk`) agrees with an attestation that carries the earlier activity's time and `state` `check_passing` or `setting_changed`.